Effort on Claude Opus 5, sent as `output_config.effort` in the Messages API, takes any of five levels and defaults to `high`, the recommended start. `xhigh` suits demanding coding and agentic work. `max` suits a task that justifies unconstrained token spending. `low` and `medium` can be used liberally as the primary control for token cost and response time, wherever evals show that quality holds. Levels inherited from an earlier model should give way to a fresh effort sweep, meaning a run of your evals across the levels.